**We always struggle to get clinicians comfortable with an AI tool. What actually won over Wondr Health's clinical team?**

The testing console did. This tool let Wondr Health's clinical and coaching teams test the responses of Wonda, the company's Claude-powered AI coach, directly and without engineering support. Anthropic's customer story credits the console with earning the clinical team's trust, and timing was central to that. In the project team's words: "Getting them into the tool early, as a partner in evaluation, not a gate at the end, was what built that confidence." The clinicians helped evaluate Wonda as it was being developed instead of only reviewing it at the finish.